**I've been treating `AnthropicBedrockClient` as the one C# client for Claude on Amazon Bedrock. A colleague says that's wrong for our endpoint. Is it?**

Your colleague may be right. The `Anthropic.Bedrock` NuGet package of the Anthropic C# SDK has two clients, and the Bedrock endpoint you call decides which to use.

- For `bedrock-mantle`, use `AnthropicBedrockMantleClient`. You can pass it a `MantleAwsClientOptions` config object, which is optional.
- For `bedrock-runtime`, use `AnthropicBedrockClient`, which is for the `InvokeModel` API. Give it either `AnthropicBedrockCredentialsHelper.FromEnv()` or explicit credentials.

If your application targets `bedrock-mantle`, switch to `AnthropicBedrockMantleClient`. If it calls `InvokeModel` on `bedrock-runtime`, the client you have is the correct one.